# How Anthropic reaches a customer-owned S3 bucket under Enterprise Frontier Safeguards

Enterprise Frontier Safeguards (EFS) is a beta offering on Claude Platform. Its customer-owned storage option keeps a workspace's Sealed Safety Data in a bucket in your own cloud account. On Amazon S3, the setup consists of three kinds of resources in your AWS account: the bucket, a KMS key, and IAM roles. CloudFormation and Terraform users get all three from one setup file. Teams that use their own tooling build each resource themselves.

The IAM roles are Anthropic's way in. Anthropic assumes them from its AWS account, `804820989669`, and acts as those roles when it works in Amazon S3 and AWS KMS.

The KMS key is the bucket's default encryption key, so it encrypts what Anthropic writes to the bucket. The setup file creates it as a single-region key with rotation on, in the same account and region as the bucket. Your account administers the key, and its policy mentions neither Anthropic nor the roles. It is a different key from the customer-managed key that can be attached to a workspace.

Because access depends on assuming roles from an outside account, an organization-level policy can block it. A resource control policy (RCP) that denies AWS STS actions to principals outside your AWS organization makes AWS refuse Anthropic's requests to assume the roles, and the roles' trust policies cannot override that refusal. The symptom appears in the Claude Console, where **Test setup** fails at the IAM roles. The remedy is an exception for Anthropic's account in that RCP. An AWS organization without such an RCP needs no exception.